**Whose key encrypts the workspace?**

Anthropic manages the encryption key for an Enterprise Frontier Safeguards (beta) workspace on Claude Platform unless you supply one. Supplying one involves two systems. Your key management service is where the key gets created. The Claude Console's Data retention page is where you register it, under **Encryption keys** in the **Organization** view, and then select it for the workspace under **Encryption key**. Decide carefully, because the result, an attached customer-managed key, is permanent.